`web_search`, Claude's web search server tool, is throttled for each organization by the Message Batches API worker. The throttle keeps highly concurrent batch processing from exhausting the organization's web-search rate limit. The batch retries throttled requests automatically, so developers do not need to handle throttling themselves. One effect remains visible: very large web-search batches might take longer to complete.